# Decision Guide: Attach a Skill or Load It from a Repository?

Skills, which are reusable packages of domain expertise, reach a Claude Managed Agents agent (beta `managed-agents-2026-04-01`) in two ways. They can be attached through the agent's `skills` array, or loaded from the root `.claude/skills` directory of a GitHub repository that a session mounts with the `github_repository` resource.

**Attach the skill when it is pre-built by Anthropic or was created through the Skills API.** In the Python SDK, both kinds go in one list:

```python
agent = client.beta.agents.create(
    name="Financial Agent",
    model="claude-opus-5-6",
    system="You are a financial analysis agent.",
    skills=[
        {"type": "anthropic", "skill_id": "xlsx"},
        {"type": "custom", "skill_id": "skill_abc123", "version": "latest"},
    ]
)
```

**Use the repository when the skill lives in your codebase**, provided the conditions below hold.

- The session runs in a cloud sandbox, since self-hosted sandboxes don't support `github_repository` resources.
- The repository is mounted from the start. One added to a running session never gets its `.claude/skills` scanned in that session.
- You trust everyone who can commit. A contributor, a merged external pull request or a compromised dependency can alter skill content, and it loads unreviewed at session start.
- Repositories with external contributors have had `.claude/skills/` audited before mounting. With tools like `bash` and `web_fetch` in the session, injected instructions can be acted upon.

**Use both when the agent needs both.** The two routes coexist. A repository skill that shares its name with an attached skill, or with a skill from a second mounted repository, does not replace it. Both remain available, and each is announced with its own path.